**How much of a Claude Code plugin loads when a path fails**

Claude Code checks the paths a plugin uses before it reads them, and a failed check doesn't always cost the whole plugin. The wording of the error tells you how much was lost.

The narrowest case is `path not read`, as in `mcp-servers path not read: ./sub/../x.json is absolute or has a ".." part`. The plugin named a file that defines MCP or LSP servers, and Claude Code didn't read that file because of its path. Everything else in the plugin loads, and only the servers defined in that file are missing.

A `path couldn't be checked` error has two possible scopes. It arises when Claude Code asks the operating system whether a plugin path exists and gets back an error other than "not found", so whatever the path names stays unloaded. When the path is a default component location, such as the `skills/` folder, the `monitors/monitors.json` file or a `SKILL.md` at the plugin root, the other components still load. When the path is the plugin's own directory, nothing from the plugin loads. Before v2.1.265, a default component folder that couldn't be checked was treated as absent, and the plugin loaded without that component and without any error.

`Plugin not loaded: its manifest ... was not read` always costs the whole plugin. The manifest is the file `.claude-plugin/plugin.json`, and the message means Claude Code couldn't confirm that a marketplace plugin's manifest is inside the plugin. For a plugin in a local marketplace, it also couldn't confirm that the manifest is inside that marketplace. The message is listed in the **Errors** tab of `/plugin`, and the reason at the end states what Claude Code found.